**Review: state file for a cost-reduction hillclimb**

A team is hill-climbing a Claude-powered app, meaning it edits the app and re-runs a fixed eval each round. The aim is a lower cost per request. The loop keeps its state in `_state.json`, and the draft under review holds only this setting:

```json
{
  "approve_each_round": false
}
```

**Comment 1: the goal is missing.** The team agreed on cost in conversation, but nothing in the file says so. A resumed session could silently go back to climbing the quality score. Record the goal explicitly:

```json
{
  "approve_each_round": false,
  "goal": {"target": "cost_usd", "direction": "lower", "hold": ["accuracy"]}
}
```

**Comment 2: keep `accuracy` under `hold`.** For a cost goal, as for a latency goal, the headline quality metric is held within noise of the baseline. Here that metric is `accuracy`. A cheaper variant whose accuracy falls outside noise does not meet the goal.

**Comment 3: add `cost_usd` to `perf_fields`.** The author noted that cost was not selected as a display column when the eval was built. That earlier choice does not matter: a cost goal requires `cost_usd` in the state file's `perf_fields`. Had the goal been latency, the same rule would apply to `latency_s`.

**Comment 4: check the subagents before tuning `effort`.** This app spawns subagents, and the plan is to try different model and effort settings. Verify first that model, effort and prompt changes arrive at every subagent and that the traces include their turns. Otherwise the rounds spent on a setting that never propagates change nothing.